# Briefing for private-practice users of product-legal matter workspaces

**Subject.** The matter-workspace skill of the product-legal plugin in Anthropic's claude-for-legal repository gives each matter (a single client engagement) its own folder, `matters/<slug>/`, where the slug is a lowercase, hyphenated name.

**Where do the details of a matter live?** They live in `matter.md`. Its template has sections for Parties (client and counterparty), Matter type with a one-line rationale, Key facts, Matter-specific overrides, Related matters and Notes on confidentiality. Key facts is 2–5 sentences on the subject of the matter, its stakeholders, what is at stake and how it differs from the default playbook. Each related matter is given by slug, with one line explaining the connection.

**How are one-off departures from house practice recorded?** The overrides section holds any deviation from the practice-level playbook that applies to that matter and no other. The template's illustrations are a client-required LoL (limitation of liability) cap that differs from the house standard, a relationship-preserving tone because the counterparty is a strategic partner, and a required governing law.

**How can a user see all matters at once?** `/product-legal:matter-workspace list` has Claude go through `matters/*/matter.md`, read status from the front-matter or first few lines, and print a table with the columns Slug, Client, Matter type, Status, Opened and Active. The active matter carries a `*`, and matters in `_archived/*`, if any exist, are grouped under "Archived".

**What keeps matters apart?** The practice-level CLAUDE.md has a `Cross-matter context:` flag that defaults to `off`. In that state, the skill says, a skill working in matter A never reads files in `matters/B/` for any other matter B. It describes that confidentiality protection as the reason the setting exists.